About 1 MB against 15 KB: that is the size gap a developer weighs when putting a report builder into the repo next to an eval from `/claude-api build-eval`. The small figure belongs to the lite builder, `build-report-lite.mjs`. The large one covers a script plus a supporting directory, and bundling that pair is an option only if it is actually present on disk. The pair is the claude-api skill's full report viewer, `build-report.mjs` with `lib/`.